Full, autonomous system access can reach a Claude Agent SDK subagent without being set on that subagent. This matters because subagents may run with system prompts unlike the main agent's and may behave with fewer constraints. Actions that no permission mode auto-approves stay outside that access. The cause is inheritance: a subagent takes on the main session's mode when that mode is `bypassPermissions`.